Not every CI test problem appears as a failing test. A coverage gap, in which tests that ought to execute are silently not running, is nicknamed "the quiet one" and counts as one of four symptoms. The other three are failures spread over unrelated pull requests, one test with an elevated flake rate, and results that disagree between a local run and the pipeline in either direction. This list opens the example test-failures triage reference in Anthropic's On-Call Kit, whose content is fictional and meant to be replaced.